**Echo chamber effects in feedback analyzed by Claude**

Echo chamber effects arise when a feedback sample overrepresents some groups of users. The Claude app reports what is in the data, and the user has to judge whether the sample reflects the actual user base. Power users may leave more feedback than typical users, and enterprise customers have dedicated account managers to channel complaints. In NPS (Net Promoter Score) surveys, promoters write thoughtful comments while detractors just pick a number. Asking Claude for a breakdown of feedback by user segment helps reveal these effects.